Wedding photographer Hana keeps her shoots on an external drive and has Cowork in Claude Desktop sort and rename the files on her Mac. Whenever she needed to pack up, she quit Claude completely first, because that was how she got the drive to eject.

Quitting should no longer be her first step. Claude Desktop v5.11492.0 (2026-11-12) improved ejecting external drives with Cowork on macOS: Claude tries to release a drive shortly after a command on it ends, so that the drive can be ejected while Claude is open.

On v5.11492.0 or later, Hana lets the command working on the drive finish, waits a moment, and ejects the drive with Claude still running. The release is an attempt rather than a guarantee, and it comes shortly after the command ends, not while it runs.